**Which blocks exactly does `"response_inclusion": "excluded"` drop?**

*Experienced with Claude's web search tool. I need the precise rule.*

It drops the nested `server_tool_use` and result block pairs whose results were consumed by a completed code execution call in the same response. It suits agentic workflows that don't need raw search content, and it requires `web_search_20260318` or later on the Messages API:

```json
{"type": "web_search_20260318", "name": "web_search", "response_inclusion": "excluded"}
```

Two kinds of results always come back in full: those from direct web search calls, and those from code execution calls that paused before completing. The API keeps them so that you can send them back in the next request. If you omit the parameter, the default is `"full"`.